**FAQ: Helm and Docker Compose deployments of the MCP tunnels setup component**

*Is there a separate image for setup?*
No. For MCP tunnels on Claude Platform, which are in research preview, the setup component is a binary named `setup` inside the `mcp-proxy` image.

*Who runs it?*
That depends on the deployment. Compose users invoke it with `docker compose run --rm setup <subcommand>`. On Helm, the chart's hooks and CronJobs run it.

*Where do the results go?*
Both subcommands, `setup init` and `setup renew-cert`, take an `--output` flag with one of two forms: `dir:/path` for a directory or `k8s-secret:NAME` for a Kubernetes secret. The Helm chart passes `k8s-secret:<release>`. If the flag is absent and the command detects that it is running in a Kubernetes pod, the destination is `k8s-secret:mcp-tunnel`. Anywhere else, the flag is required.

*Do the two deployments start with different token versions?*
They start with the same one. The Helm chart and the Compose example each pass `1` as the initial `--token-version` to `setup init`. The flag itself has no default. It is a change-detection string, and a re-run of `setup init` with a new value rotates the tunnel token.

*Does either deployment need `ANTHROPIC_SERVICE_ACCOUNT_ID`?*
`setup init` does not require it. The command authenticates through Workload Identity Federation, and the setup component works out the service account from the federation rule, which is identified by `ANTHROPIC_FEDERATION_RULE_ID`.